An IT manager at an architecture studio checks his monitoring console after a designer has spent the afternoon having Claude run scripts on her workstation. The workstation already has security software installed, yet the console shows nothing of what those scripts did, and he wants to know why.

The explanation lies in where the code runs. Claude Cowork runs code in a virtual machine on the user's computer, and the computer's own endpoint detection and response (EDR) sensor can't see into that virtual machine. A sensor installed on the workstation itself therefore has no view of the activity inside.

The beta that Anthropic announced on November 2, 2026 addresses this gap by letting an organization run its EDR sensor inside the Claude Cowork virtual machine. The manager needs a sensor running in the virtual machine, because the one on the workstation can't look in.